# Questions and answers: how a Claude Code runner VM finds and trusts the Agent Proxy

These answers cover a Claude Code self-hosted runner on a Linux VM, pointed at the self-hosted Agent Proxy (public beta). The example commands are for Debian or Ubuntu on x86-64.

**Where does the `claude` binary come from?**
Root looks up the release with `CLAUDE_CODE_VERSION=$(curl -fsSL https://downloads.claude.ai/claude-code-releases/latest)`. In that same shell, the commands from the runner image's `RUN` lines install a root-owned `/usr/local/bin/claude`.

**Which setting holds the proxy's address?**
The example `claude-runner.service` unit sets `SELF_HOSTED_RUNNER_AGENT_PROXY_URL=https://<proxy-host>:8443`. Every time a runner is started, it needs both the proxy's address and a hosts entry for it.

**Which certificate authority (CA) files does the VM need?**
It needs two, `interception-ca.crt` and `serving-ca.crt`. From their folder, run:

```bash
sudo install -D -m 644 -t /usr/local/share/ca-certificates/agent-proxy interception-ca.crt serving-ca.crt
```

Afterwards, root runs the commands from the `RUN` line that adds the Agent Proxy CAs to the runner image, which creates `/etc/ssl/agent-proxy-cas.pem`.

**Which variables point at certificates?**

| Variable | Value in the unit |
| :- | :- |
| `NODE_EXTRA_CA_CERTS` | `/etc/ssl/agent-proxy-cas.pem` |
| `SSL_CERT_FILE` | `/etc/ssl/certs/ca-certificates.crt` |
| `REQUESTS_CA_BUNDLE` | `/etc/ssl/certs/ca-certificates.crt` |

**When is the egress rule applied, and how is it checked?**
The egress rule, which restricts what runners can reach, is applied by the runners' own tag, account or pod selector before any runner it selects has started. For a runner directly on a VM, this command shows whether the rule is loaded and lists the proxy's address:

```bash
sudo nft list table inet claude_runner
```